The `:admin` suffix marks the second member of a scope pair in the classic OAuth scopes reference of the Zoom plugin (in Anthropic's knowledge-work-plugins repository). An OAuth scope is a named permission that an app requests. For Zoom Events files, hubs, registrants, reports, sessions and speakers, every scope appears once in a plain form and once with `:admin` appended, as with `zoom_events_sessions:read` and `zoom_events_sessions:read:admin`. The two forms of each pair list identical associated APIs, sometimes in a different order.